**Questions and answers: calibrating the Binder Gauntlet screen on PD-L1**

*What is being calibrated?*
The screen is the check that the binder-gauntlet skill in anthropics/life-sciences applies to its de novo miniprotein designs. Part A3 of the gauntlet, the skill's checking procedure, sends the sequences in `controls/` through exactly that screen, and `rubric.md` Part 3 reads the design panel against them.

*Can the screen be calibrated without designing anything?*
Yes. One of the two uses of the PD-L1 sample is calibration on its own, under `rubric.md` Part 3: the reference panel goes through the user's screen and nothing else does.

*How much compute does that take?*
About one GPU-hour.

*Does the panel hold a positive that the screen is known to detect?*
It does. The control is the Fv (the VH and VL domains) of an approved anti-PD-L1 antibody, joined into a single VH–linker–VL chain. Its parts are cut from the heavy and light chains of PDB 5GRJ.

*Is that a natural sequence?*
No, the single chain is a construction. The skill's `backtests.md` §1 covers how it is made and why.

*Does the screen see every approved antibody?*
It does not. The same part of `backtests.md` says which approved antibodies the screen misses.

*What form of PD-L1 does the sample use?*
The design construct is the IgV domain in bare form. Glycans and membrane are absent, and no PD-L2 is present to be selective against.